Helen, a bookkeeper, has just received a new Windows laptop and also keeps a Mac at home. She'd like to start Claude the way she starts any other program, and she has rarely installed software herself.

Claude Desktop is the app she needs. It runs on Windows 10 or higher and macOS 13 (Ventura) or higher, and installation follows the same short sequence on both:

1. Pick the version that matches the operating system. On the laptop, Helen finds Windows and clicks "Download." On the Mac, she finds macOS and clicks "Download."
2. When the download is complete, open the file to finish the installation.
3. Launch Claude from the Start menu on Windows or from the Applications folder on the Mac.
4. Sign in with her account to get started.